**Q: The customer pushed back on our price. I assumed Claude for Manufacturing would start a fresh quote and re-run the CAD estimate. Is that how it works?**

No, the `quote-build` skill in the Claude for Manufacturing plugin rules out both. When a customer counters, it tells Claude to revise the existing quote in place and keep a change record that preserves what changed and why. The quick-start line is: "On a counter: revise in place with a change record. Never a second quote, never reopen CAD."

To start the revision, say something like "the customer came back on price," which is one of the phrases that the skill's description lists as a trigger.